A spreadsheet with hand-built formulas is how Elena, head of customer success at a small analytics vendor, grades her accounts. She pastes in login counts, ticket totals and survey scores, and the customer's agreed goals never make it into the math.

The /pipeline-review skill in the Sales plugin for Claude Cowork covers all four inputs. It scores account health from usage, tickets, NPS (Net Promoter Score) and the success plan, so the goals count alongside the product, support and sentiment signals. Elena adds the Sales plugin, places the usage export, success plan and NPS responses in a folder, points Cowork at the folder, and runs /pipeline-review. If an admin manages plugins and Sales isn't available to her yet, a plain Cowork prompt naming those four sources also produces an account health summary.